**A conversation about a missing Render button**

Two developers are reading `report.html` from a `/claude-api hillclimb` run, in which a Claude app is improved iteratively against a fixed eval. They have the full viewer open.

**Ana:** Last round the assistant's fenced `json` block had a "> Render" toggle. Now it is gone.

**Ben:** That toggle appears automatically for fenced `html`, `svg` and `json` blocks in an assistant turn's `content`. Did the runner change?

**Ana:** It now saves the output and attaches it:

```json
{"role":"assistant","content":"...","attachments":[{"kind":"json","ref":"v3/out/case_12.json"}]}
```

**Ben:** That explains it. The viewer gives each artifact one slot. Once a turn has `attachments`, it turns off the inline-render toggle for fenced blocks in that turn's text. The output lives in `attachments` once, and the response text is left as plain source.

**Ana:** So where do I read the JSON?

**Ben:** Below the turn. Kinds `json` and `text` show in a `<pre>` block. An `image` or `svg` is drawn inline, `html` goes in a sandboxed scrollable iframe, and `pdf` uses the browser's native viewer. All of those have a Hide/Show toggle.

**Ana:** Next month the app will write pptx decks.

**Ben:** Those use kind `file`, like docx, and you get a download chip instead of a preview.

**Ana:** Suppose we want a real preview.

**Ben:** Then we extend the viewer. The component to edit is `ArtifactView` in `report/frontend/atoms.jsx`, and `frontend/scripts/build.sh` rebuilds it. Keep in mind that the claude-api skill does not extract the frontend sources.